**Where are the organization management calls in the Claude Python SDK?**

*I want a script that prints details about our Anthropic organization. Later a teammate will port it to TypeScript. Will they have to learn a whole different interface?*

Organization management belongs to the Admin API, which the Python SDK exposes under `client.beta.organization` in releases from August 26, 2026 on. To get the organization's own info, call `retrieve()`:

```python
org = client.beta.organization.retrieve()
```

Your teammate won't need to relearn much, because every Admin API operation has the same shape in each SDK language and only the accessor style changes. TypeScript writes sub-resources in camelCase, such as `apiKeys` and `rateLimits`. Java chains methods, starting with `client.beta().organization()`. In Go, the organization info call is named `Organization.Get(ctx)`.